To get the dollar cost of a single Claude Opus 5.5 (`claude-opus-5-5`) call in Python, multiply each token count by its per-million list price and divide by 1,000,000. One-hour cache writes bill at 2x input and 5-minute writes at 1.25x. Another model needs its own three prices, including its own cache-read price. Pass the function the `response` from `client.messages.create`; it reads `response.usage`.

```python
def request_cost(response):
    INPUT, CACHE_READ, OUTPUT = 4.00, 0.20, 20.00  # Claude Opus 5.5
    u = response.usage
    cw = u.cache_creation
    one_hour = cw.ephemeral_1h_input_tokens if cw else 0
    five_min = cw.ephemeral_5m_input_tokens if cw else 0
    return (
        u.input_tokens * INPUT
        + one_hour * INPUT * 2.0
        + five_min * INPUT * 1.25
        + (u.cache_read_input_tokens or 0) * CACHE_READ
        + u.output_tokens * OUTPUT
    ) / 1_000_000
```